# Questions and answers on `anthropic_beta_memory` metadata and headers

These questions concern the `anthropic_beta_memory` data source in the Anthropic Terraform provider, which reads memories (text documents held in a memory store).

**Does a configuration have to enable the memory beta header?**
No. `agent-memory-2026-07-22` is always sent in the `anthropic-beta` header. The optional `betas` argument, a List of String, supplies further values on top of that one and the provider's `betas`.

**What is available when the text is not fetched?**
`content_size_bytes` and `content_sha256` are set whichever `view` applies, "basic" or "full". The first is the content's size counted in UTF-8 bytes. Because both are always present, a change can be detected without fetching the content.

**Can a client reproduce `content_sha256`?**
Yes. It is a 64-character lowercase hex SHA-256 digest computed over the UTF-8 `content` bytes, and the server does not normalize them. A locally computed hash therefore works for staleness checks and as the value of a `content_sha256` precondition on update.

**How is the latest memory version recognized?**
No flag on a version marks it as latest. The `memory_version_id` attribute names the version (`memver_...`) that holds the current content, and version IDs are compared against it.

**What format do the timestamps use?**
RFC 3339 applies to both `created_at`, the creation time, and `updated_at`, the time of the last change.

**Where is the author of the last change recorded?**
It is recorded on the memory version that `memory_version_id` points to, in that version's `created_by` field.